`_meta` carries protocol and identity details in Model Context Protocol (MCP) version 2026-07-28 messages. In an example vacation-booking exchange that uses elicitation (a server asking the user for input), both the first `tools/call` request and its retry include `params._meta` with the protocol version, the client's `name` and `version`, and the client's capabilities:

```json
"_meta": {
  "io.modelcontextprotocol/protocolVersion": "2026-07-28",
  "io.modelcontextprotocol/clientInfo": {
    "name": "example-client",
    "version": "1.0.0"
  },
  "io.modelcontextprotocol/clientCapabilities": {
    "elicitation": {}
  }
}
```

The server's results have their own `_meta`, holding `"io.modelcontextprotocol/serverInfo"` with a `name` and a `version`.